**`timedOutAfterMs` on `BashToolOutput`**

`timedOutAfterMs` is a field that version 0.3.210 of the Claude Agent SDK for TypeScript added to `BashToolOutput`, the output of the Bash tool. It is set when a command is auto-backgrounded on timeout, meaning that the command reached its timeout and was moved to the background automatically.